**When everyone on the team was an administrator**

A five-person board-game café chain made every staff login a full administrator of its inventory agents, and staff sign in with Google. It's upgrading self-hosted Claude Managed Agents from 0.17.0 to 0.20.0.

Version 0.20.0 doesn't start if `admin` goes to everyone through `default_role` or through a group pattern such as `*`. The owner gives `admin` only to named groups. Staff moved to a lower role see only what they created, so a manager who needs to view colleagues' sessions will notice the difference.

Google is also an issuer that other organizations share, as is GitHub Actions. With a shared issuer, the deployment must limit who gets a role. Otherwise the server might not start, or strangers might be able to sign in. Both changes apply to upgrades from 0.17.0 or earlier.